# How to move a Zoom JWT app to Server-to-Server OAuth

The JWT app type on Zoom Marketplace is deprecated. The deprecation concerns that app type, and it does not affect JWT token signatures used elsewhere, such as in the Zoom Video SDK. Server-to-Server OAuth is the Zoom flow that needs no user interaction and suits backend automation, bots and integrations.

The authentication-flows guide in the partner-built Zoom plugin, found in Anthropic's knowledge-work-plugins GitHub repository, sets out the migration in five steps:

1. Create a Server-to-Server OAuth app.
2. Request the same scopes.
3. Replace JWT token generation with the OAuth token endpoint.
4. Test all endpoints.
5. Delete the JWT app.

Step 2 deals with scopes, the named permissions that an OAuth app requests. The guide's list of common scopes describes what each one covers. For user data, `user:read` reads a user profile, `user:read:admin` lets an admin read all users, and `user:write:admin` lets an admin manage all users. Access to recordings comes from `recording:read`, and managing them takes `recording:write`. Webinar data is read with `webinar:read`, webinars are managed with `webinar:write`, and reports are viewed with `report:read:admin`.

As an illustration, a backend job that reads all users and views reports corresponds to `user:read:admin` and `report:read:admin`. In the guide's order, testing every endpoint comes fourth and deleting the JWT app comes last.